Merchants, finance and operations teams, and developers integrating Pine Labs are the intended users of one plugin in the Claude marketplace. It lets people query Pine Labs payments data through Claude in plain language and supplies developers with integration help. The plugin designed for these three groups is Pine Labs Payments Assistant, and its listing is where the audience is stated.